**How long a credential helper may run in Claude Desktop on 3P**

Sixty seconds is the time that Claude Desktop on 3P gives a credential helper per run unless an administrator configures otherwise. The helper is the program named in `inferenceCredentialHelper`, and it prints the token for the inference provider to stdout. A helper that needs more time can be granted up to 600 seconds and no more, although mid-turn recovery runs (`CLAUDE_HELPER_CONTEXT=mid-session-refresh`) stay capped at 20 seconds. The key that controls the per-run limit is `inferenceCredentialHelperTimeoutSec`.